**Q: Exact `tools` array for web search plus code execution on the Claude API?**

Two entries, each with a `type` string and a `name`:

```json
{
  "tools": [
    { "type": "web_search_20260209", "name": "web_search" },
    { "type": "code_execution_20260521", "name": "code_execution" }
  ]
}
```

The web search entry uses type `web_search_20260209` with the name `web_search`, and the code execution entry uses type `code_execution_20260521` with the name `code_execution`. This JSON shows only the `tools` part, so the rest of the request still has to be filled in around it. Together the two tools form the research agent pattern on Claude Platform, in which search finds sources and Python code then processes, tabulates or visualizes what was found.